**Q: I assumed the procedure-coding skill ships with the CPT code set built in, so it works the same with or without a connector. True?**

That assumption is mistaken. CPT descriptors are AMA-licensed and are not bundled with the procedure-coding skill in Anthropic's anthropics/healthcare repository. When no CPT lookup connector (the one that provides `cpt_search_codes`) is available, the skill tells Claude to propose CPT codes from its own knowledge of the current code set. It must also state that those codes are pending verification against the user's licensed CPT reference. A coder working without the connector still gets proposed CPT codes for the encounter, but they carry that caveat and need to be checked against the licensed reference.